Recovering from lost access in the Enterprise Frontier Safeguards beta starts with your Anthropic account team, which takes the request to restore it. An open Safety Case, the report of flagged activity, also needs your response. The Safety Cases API will refuse your key for as long as the entire organization is affected. The loss can be much smaller, down to one user or one user profile, and the case can name that profile when you send one. Anthropic calls this action a suspension.